**Changing the host that serves SPIRE's discovery document**

Suppose a team federating SPIRE with the Claude API decides to serve its discovery document and JWKS from `oidc-discovery.prod.example.com`. That choice has to show up consistently. The OIDC Discovery Provider needs the hostname, issued JWT-SVIDs (SPIRE's signed identity tokens) need the matching URL as their `iss` claim, and the federation issuer registered with Anthropic needs that URL too. The provider side is the `domains` list, and the token side is SPIRE Server's `jwt_issuer`:

```text
domains    = ["oidc-discovery.prod.example.com"]        # discovery provider
jwt_issuer = "https://oidc-discovery.prod.example.com"  # SPIRE Server
```